**Q: A colleague told me Zoom publishes sample projects that use Claude, one for meetings and one for chat. Is that right?**

Your colleague is right. The partner-built Zoom plugin in Anthropic's knowledge-work-plugins repository lists official Zoom sample repositories, and two of the descriptions name Claude. The meeting one is `meetingbot-recall-sample`, a meeting bot built with Recall.ai and Claude, which the list files under the Zoom Apps SDK. The chat one is `zoom-chatbot-claude-sample`, described as "Anthropic Claude in Team Chat" and filed under Team Chat & Chatbots. Zoom hosts both, at github.com/zoom/meetingbot-recall-sample and github.com/zoom/zoom-chatbot-claude-sample.